A head of product at a mid-sized software company is weighing whether to try an AI tool with a handful of product managers and wonders whether a small trial will ever grow into something larger. One reference point comes from Anthropic's Q&A with nine HubSpot leaders about Claude Cowork, the product that gives Claude access to local files and lets it complete tasks autonomously. Asked what surprised the team most about how Cowork spread inside the company, Kolin Koehl, Sr. Director of Product Management and GM of Service Hub at HubSpot, answered: "How quickly it clicked for PMs." According to Koehl, it started as a pilot and immediately turned into onboarding HubSpot's entire PM org. This is Koehl's account of one company, and the surprise was the speed of the move from pilot to full onboarding.